A developer at a streaming service wrote his own program to answer an agent's requests to cancel subscriptions. It runs in the company's sandbox and executes every request the moment it arrives, without checking whether that call was allowed.

The program is a hand-written worker for a self-hosted sandbox in Claude Managed Agents (beta), and the cancel function is a custom tool, requested through `agent.custom_tool_use` and answered through `user.custom_tool_result`. A worker you write yourself should act on each custom tool call's permission outcome, so he needs to add that handling.

The prebuilt SDK worker, `EnvironmentWorker` in the Python, TypeScript and Go SDKs, acts on the permission outcome of each custom tool call, but the behavior applies to the SDK versions that Anthropic lists as supporting it. If he moves to the SDK worker, he should confirm that his installed version is one of them.